While setting up his second legal assistant, a staff attorney notices that it never asked for the company's size or jurisdictions but did ask about house style. He wants to know where the line falls.

According to the cold-start-interview skill of the ai-governance-legal plugin, Anthropic's claude-for-legal plugins keep certain answers in a shared company profile at `~/.claude/plugins/config/claude-for-legal/company-profile.md`. It holds practice setting, company name, industry, what the company sells, size, jurisdictions, regulators, risk appetite and escalation names. Once the profile exists, these questions should not be re-asked.

Plugin-specific questions stay per plugin. The skill's examples are playbook positions, review framework, house style and supervision model. Size and jurisdictions belong to the shared group, while house style belongs to the per-plugin group, which accounts for what the attorney saw.